A security manager at a regional hospital group is preparing a budget request and wants to know whether her team's slow patching is unusual or part of a wider pattern. In "Seven security projects for defenders to start now," published December 18, 2026, Anthropic Cybersecurity Lead Michael Moore cited figures from Verizon's latest Data Breach Investigations Report that answer her question. Organizations fully remediated only 26% of the CISA Known Exploited Vulnerabilities found in their environments in 2025. The year before, the figure was 38%. The same report found that the median time to full resolution grew from 32 days to 43. Moore used these numbers to open his case for shortening vulnerability and patch timelines, the fourth of the seven projects. For the manager, they show that fewer of these known exploited flaws were being fully fixed and that fixes were taking longer.